A driver trainer at a furniture delivery firm likes to use files from the fleet system in her coaching sessions. The firm uses MyGeotab, and a coworker has suggested working with the fleet's data through Claude. She asks whether that route has any tools for media or only for numbers and reports.

The coworker means MyGeotab MCP, a plugin in the Claude marketplace on claude.com that brings live fleet data from MyGeotab into Claude. Two of the 24 tools on its listing are named for media: `DownloadMediaFile` and `GetMediaUrl`. One name refers to downloading a media file and the other to getting a media URL. For the rest of her coaching work, the listing says that the plugin lets users analyze trips and driver behavior and stay on top of safety exceptions.